**One setting for current and future plugins in a marketplace**

Setting availability plugin by plugin is unnecessary when a whole marketplace should behave alike. In a Claude Enterprise organization, a default placed on an organization-owned marketplace is reported as `organization_installation_preference` by each plugin there that has no organization-wide setting of its own, and it extends to plugins added later. Whether the marketplace is `manual` or synchronized makes no difference, but personal marketplaces of members are refused with `403`. You set the default through the Plugins API by sending `POST /v1/organizations/plugin_marketplaces/{marketplace_id}` with a key scoped `write:plugins`, and the marketplace is returned in the response.